# Lab: observe that previews stay on their own thread

**Aim.** Confirm that a stream connection in Claude Managed Agents (beta) previews only the thread it reads. A preview is the live text delivered by `event_delta` events ahead of the complete, buffered `agent.message`.

**Setup.** You need the Python SDK, a `client`, and a multiagent `session` that already has at least one child thread and gives its subagent further work during the lab.

**Step 1: classify the threads.**

```python
for thread in client.beta.sessions.threads.list(session.id):
    role = "primary" if thread.parent_thread_id is None else "child"
    print(thread.id, role)
```

The primary thread has a null `parent_thread_id`, and the children have a non-null one.

**Step 2: listen at the session level.** In one process, open `client.beta.sessions.events.stream(session.id, event_deltas=["agent.message"])` and print its deltas.

**Step 3: listen to a child.** In a second process, run:

```python
child_thread = next(
    thread
    for thread in client.beta.sessions.threads.list(session.id)
    if thread.parent_thread_id is not None
)

with client.beta.sessions.threads.events.stream(
    child_thread.id,
    session_id=session.id,
    event_deltas=["agent.message"],
) as stream:
    for event in stream:
        if event.type == "event_delta":
            print(event.delta.content.text, end="")
        elif event.type == "session.thread_status_idle":
            break
```

The thread ID is positional, and the session ID is passed as `session_id`.

**Expected result.** The first process shows the primary thread's text forming. The subagent's previews appear only in the second process, because they are never cross-posted to the session-level stream.

**If the second process prints nothing.** The turn may not have touched that child, the connection may have opened after the model request began, or `event_deltas` may be missing. The first process's opt-in does not cover the second.

**Caution.** This lab omits the `agent.message` branch to isolate previews. An application must render that buffered event, since deltas might be shed under load.